Drivers using a roadside-help app should see Claude's tyre-changing steps appear bit by bit instead of waiting for the full answer. The Java developer reaches for `StreamResponse`, the SDK's streamed-response type, and tries two imports. First comes `com.anthropic.models.messages.StreamResponse`, then `com.anthropic.core.StreamResponse`. Neither compiles.

The second attempt is close. The Claude API Java SDK places `StreamResponse` in the `http` subpackage of `com.anthropic.core`, so the full name has one more segment:

```java
import com.anthropic.core.http.StreamResponse;
```

A wildcard such as `import com.anthropic.core.*;` would not help either. It covers classes directly in that package, such as `JsonValue` and `JsonField`, and Java wildcards skip subpackages. The message types for the app's request are imported separately, from `com.anthropic.models.messages` when the code calls `client.messages()`.